**"Default" in a scheduled task's model menu**

In Claude Code Desktop, a scheduled task's model menu button shows **Default** plus a model name when two conditions hold: **Only on this computer** is on, and the account can use a model its organization set in managed settings. An organization that set Sonnet 4.6 sees **Default · Sonnet 4.6**. If Desktop can't name the model, the button reads **Default · Set by admin**. Keeping **Default** starts runs on the organization's model, except that a catch-up run starting as the app opens can use the account's runtime default instead.